`client.beta.promptCaching.messages.create` is a call found in outdated prompt caching examples for the Anthropic TypeScript SDK. Running it can produce `TypeError: Cannot read properties of undefined (reading 'messages')`, which typically shows up once the SDK has been upgraded or when such an example is reused. Prompt caching, Claude's way of resuming from a cached prompt prefix, is available on `client.messages` without the beta prefix.

Replace this:

```typescript
client.beta.promptCaching.messages.create(/* ... */);
```

with this:

```typescript
client.messages.create(/* ... */);
```